**Q: We're deciding how to expose our remote MCP server to Claude Code. WebSocket sounds appealing, but our users sign in with OAuth. Which way should we go?**

Go with HTTP. A remote WebSocket MCP server holds a persistent bidirectional connection with Claude Code, but three needs point to HTTP instead: OAuth, the `claude mcp add --transport` flag, and MCP events. OAuth alone settles your case, because WebSocket authentication is header-only.

An HTTP server is added like this:

```bash
claude mcp add --transport http <name> <url>
```

WebSocket remains an option for a server that needs none of those three. Such a server is configured in `.mcp.json` or with `claude mcp add-json`, since `--transport` doesn't accept `ws`.